The build fails for a developer writing a Go chat bot for a tabletop gaming community. She pasted in a few lines meant to print a record of each Claude call to her terminal, and the compiler now reports `otel`, `stdouttrace`, `propagation` and `sdktrace` as undefined.

Console tracing of the Anthropic Go SDK with OpenTelemetry uses four OpenTelemetry imports:

```go
import (
    "go.opentelemetry.io/otel"
    "go.opentelemetry.io/otel/exporters/stdout/stdouttrace"
    "go.opentelemetry.io/otel/propagation"
    sdktrace "go.opentelemetry.io/otel/sdk/trace"
)
```

Each has a job in the setup. `otel` holds `otel.SetTracerProvider` and `otel.SetTextMapPropagator`. `stdouttrace` creates the exporter that prints spans, the timed records of operations, through `stdouttrace.New`. `propagation` supplies `propagation.TraceContext{}`. The last import is aliased: `sdktrace` is the local name given to `go.opentelemetry.io/otel/sdk/trace`, which is why `sdktrace.NewTracerProvider` resolves only once the alias is written.